Not every entry in a session-scoped file list is something the agent produced. If you mounted `data.csv` into a Managed Agents session, the list for that session holds it too. A Java routine that collects output files with the Anthropic SDK should therefore pass over non-downloadable entries before attempting a download, which it does by testing `entry.downloadable()`. In this loop, `page` is the result of the beta call `client.beta().files().list(...)` with `scopeId` set to the session ID.

```java
for (var entry : page.autoPager()) {
    if (!entry.downloadable().orElse(false)) continue; // the list also holds mounted files
    // download the entry here
}
```